**Attacker time and defender time compared**

Anthropic's post "Seven security projects for defenders to start now," published December 18, 2026 by Cybersecurity Lead Michael Moore, cites outside research on how quickly each side moves.

| Who measured it | What was measured | Result |
|---|---|---|
| CrowdStrike | Fastest move by criminal intruders from the first compromised system to another, 2025 | 27 seconds |
| CrowdStrike | Average time for that same move, 2025 | 29 minutes |
| Palo Alto Networks Unit 42 | Initial access to data exfiltration, in the fastest quarter of cases it investigated | 72 minutes |
| VulnCheck | Share of vulnerabilities first known to be exploited in 2025 that were under attack on or before the day their CVE was published | Nearly 29% |
| Verizon's latest Data Breach Investigations Report | Median time to full resolution | 43 days, up from 32 |
| Verizon's latest Data Breach Investigations Report | CISA Known Exploited Vulnerabilities found in organizations' environments that were fully remediated, 2025 | 26%, down from 38% the year before |

The intrusion figures are counted in seconds and minutes, while the remediation figure is counted in weeks. Moore notes that a low-severity alert can become a serious incident before anyone has opened the ticket, even though many response plans assume one incident at a time and a day or two to get organized.

He ties the VulnCheck finding to cases where no patch exists. Teams should decide ahead of time which mitigations they can apply within hours, whether that means disabling a feature, restricting access, or taking a system offline. They should also ask vendors how quickly they ship fixes and write the answer into their contracts.